**How to start and check a Claude Managed Agents project with the `claude-api` skill**

Claude Managed Agents (beta) is Anthropic's hosted surface for server-managed stateful agents. Anthropic hosts tool execution, agent configs are persistent, and every session has its own sandbox. The `claude-api` skill, an Agent Skill bundled with Claude Code, supports the work in these steps.

**1. Confirm platform support.** The skill's deployment constraints describe which platforms support Managed Agents. On a platform that does not, the alternative is the Messages API with tool use.

**2. Run onboarding.** This subcommand starts an interview-driven walkthrough for setting up a new agent:

```text
/claude-api managed-agents-onboard
```

**3. Write the client in your language.** Managed Agents docs exist for Python, TypeScript, C#, Go, Java, PHP, Ruby and cURL, the same eight that the skill covers for the Messages API. They show how to create persistent agents, start sessions, stream events and handle tool confirmations.

**4. Ask about client patterns.** Five topics are documented, and each can be raised with Claude directly:

- Lossless stream reconnect
- The `processed_at` queued/processed gate
- Interrupt handling
- File-mount pitfalls
- Credential handling

Asking Claude to build, debug or optimize something with Managed Agents activates the skill automatically, so a request such as "help me reconnect to this session's event stream" is enough.

**5. Check the settings.** The security subcommand belongs to the skill as bundled with Claude Code:

```text
/claude-api managed-agents-secure
```

It checks the agent's settings against the guide "Secure your Managed Agents deployment". Because the check is read-only, running it does not alter the agent.